**Q: I typed `/*` as a path on our Claude Tag authorization server connection, assuming it meant "everything". Apparently it doesn't. How do I get rid of it?**

In these paths `*` matches only a literal `*`, so it isn't a wildcard. The entry can be in either of two places. Start with the easy one: open the connection's **Edit connection** dialog and look under **Path prefixes**. If `/*` is listed there, delete it and save.

It may also be in **Allowed API paths**, which you entered when connecting the server and which the console doesn't show. That list can be changed only by removing the server and connecting it again. Collect the server's values before removing it, and reset any **Methods** or **Path prefixes** limits afterward.